A Python script at a manufacturing company should make a company-owned quoting plugin available to one department. The developer's draft passes the plugin ID as the first argument, which is the wrong order for this call. In the Anthropic Python SDK, the Plugins API method for setting an installation setting (the rule for who can use an organization-owned plugin) takes the target first. The `plugin_id` and `installation_preference` arguments follow as keywords:

```python
client = anthropic.Anthropic()

setting = client.organization.plugins.installation_settings.update(
    "rbac_group_01F3xQqQzXyWvUtSrQpOnMlK",
    plugin_id="plugin_01Hq3vX8kZcN2mB7pR4tY9wL",
    installation_preference="available",
)

print(f"installation_preference: {setting.installation_preference}")
```

Here the target is the department's `rbac_group_` ID, while the literal `organization` would apply to the organization-wide setting. The call works for Claude Enterprise organizations only and needs an Enterprise Admin API key with the `write:plugins` scope.